**Q: I'm new to Claude Code and keep seeing "tokens". What are they, and where do I check how many I've used or how close I am to my limit?**

A token is the unit that models use to measure text, and one token is roughly ¾ of a word. Usage limits and API billing are both counted in tokens.

Claude Code answers your two questions with two different commands. `/cost` is about the session you are in: it shows token usage and spend for that session. `/usage` is about your plan: it shows the plan's usage limits and your current rate-limit status. Run `/cost` to learn what this run has consumed, and `/usage` to learn where you stand against your limits.